When members of a Team or Enterprise organization want Claude's beta tools for scientific research, known as Claude Science, the step that makes them available falls to an Owner or Primary Owner. That person opens the organization's settings and switches the feature on under Organization settings > Claude Science, which is located at claude.ai/admin-settings/claude-science. Claude Science itself is then used at claude.ai/science.